**Q: We call the Compliance API from two jobs with different keys. One now logs `API key has expired.` Which key is it?**

It's the Console Admin API key, the one that starts with `sk-ant-admin01-...`. That 401 `authentication_error` message means a Console Admin API key's expiration date has passed. Compliance Access Keys, which start with `sk-ant-api01-...`, are not created with an expiration date, so this message isn't about them.

Retrying the request won't help. The fix for an expired key is to create a new key and switch the job over to it. Re-enabling is the remedy for a different message, `API key has been deactivated.`, and it works only when the key was disabled rather than deleted.